**The served-version change endpoint for organization-owned plugins**

The served-version change, `POST /v1/organizations/plugins/{plugin_id}`, selects which stored version of an organization-owned plugin Claude Enterprise members receive. An older version ID performs a rollback. A newer one promotes a build that was stored but never served. No version is created by the call, and members have the change before the response comes back. The response body is the plugin. The Enterprise Admin API key needs `write:plugins`, and calling the endpoint on a plugin that a member owns gives a `403`.